# Checklist: saving an on-demand prompt as a Manual task in Claude Code Desktop

The **Manual** option gives a local scheduled task no schedule at all. The task waits until you click **Run now**, which suits a prompt you want to keep and trigger yourself, such as a pre-release audit. Local tasks require Claude Desktop 1.1.5368 or later.

**Reach the Manual option**

- [ ] If starting a new task shows a menu with **Local** and **Cloud**, select **Local**. On the page titled **New local routine** or **New local scheduled task**, fill in a unique **Name**, a **Description** and the **Instructions**, picking the permission mode, model and folder in the instructions box. **Schedule** lists all six options there, Manual included. Hovering over an unavailable **Create** button reveals what remains to be filled in.
- [ ] If the **New scheduled task** dialog opens, turn on **Only on this computer** in **Advanced settings**. The **Trigger** card is then limited to Hourly, Daily, Weekdays and Weekly, so pick one, create the task, and change it to **Manual** in the **Edit** form, where **Custom** is also offered.

**Prepare it for smooth runs**

- [ ] Click **Run now** once and answer "always allow" to each permission prompt, so that future runs bypass most of them. The detail page is where you review and revoke those approvals.
- [ ] If the task edits files in its folder, set its permission mode to **Accept edits**. An "always allow" on such an edit moves just that one session to the mode.

**If Run now is skipped**

- [ ] See whether the task's model requires usage credits on your plan, since Desktop can skip runs in that case, manual ones included. On the detail page, switch models or choose to continue with usage credits.